A bicycle maker ordered frames to arrive in monthly shipments, and one shipment came in with bad welds. Its lawyer has to decide which legal standard the letter to the supplier should rest on.

The `/demand-draft` skill in the litigation-legal plugin of Anthropic's claude-for-legal repository sets a default for this situation. For any breach-of-contract demand over a multi-delivery goods contract under the U.C.C. (multiple shipments, lots or deliveries over time), it tells Claude to use the installment-contract framework of U.C.C. § 2-612, "substantial impairment of the value of the installment." It prefers that framework over § 2-601's perfect-tender rule and § 2-711's single-delivery buyer's-remedies framework.

The skill's reason is that perfect tender applies cleanly to single-delivery contracts and does not transfer cleanly to installment contracts. Had the frames been ordered as one delivery, the letter would use § 2-601 framing. The skill's instruction on the two standards is "Do not conflate them."